**Correlating Claude Code log events with traces**

Claude Code sends events through the OpenTelemetry logs/events protocol and can also export spans, the timed units of a trace, through its beta tracing feature. To relate the two streams, it stamps an event with the identity of whichever span was active when the event was emitted. This applies once tracing has been turned on, which is not the default. The fields that hold that identity on the event record are `trace_id` and `span_id`.